# Worked Example: Sizing a Claude Code Rate Limit Request for 200 Developers

A platform lead is rolling out Claude Code to 200 developers through a Claude Console (API) organization and needs a total figure for tokens per minute (TPM).

**Step 1: Find the band.** For larger teams, the recommended per-user values are 25k-35k TPM and 0.62-0.87 requests per minute (RPM) at 50-100 users, 15k-20k TPM and 0.37-0.47 RPM at 100-500 users, and 10k-15k TPM and 0.25-0.35 RPM at 500 users and above. A group of 200 falls in the 100-500 band.

**Step 2: Multiply by headcount.** The lead picks the top of the band, 20k TPM per user:

```text
200 * 20,000 = 4,000,000 TPM
```

The request is for 4 million total TPM.

**Step 3: Read the result correctly.** Those 4 million tokens per minute form one organization-level limit. Nobody is individually held to 20k TPM, and a developer can temporarily use more than the calculated share when others are inactive. The same reasoning explains why the per-user figure here is lower than the 25k-35k suggested for a 75-person team: as organizations grow, fewer of their users tend to work in Claude Code concurrently.

**Step 4: Check for unusual concurrency.** The recommendation rests on typical usage, where many developers are idle at any given minute. If the lead plans a live training session in which a large group uses Claude Code simultaneously, that assumption weakens, and a higher TPM allocation per user may be needed.